You clicked **Accept terms** for the Enterprise Frontier Safeguards (EFS) beta on Claude Platform on AWS, yet access hasn't arrived. Anthropic may still lack its record that your organization processes no protected health information (PHI). When the Verification Portal raises PHI, its prompts are the way to proceed. When it doesn't, your Anthropic account team adds the record on request. HIPAA readiness is ruled out afterward. Companies holding both a Business Associate Agreement and Legacy Zero Data Retention shouldn't confirm this for their current organization, and should use EFS in a new one.